Payroll-prep, a skill in Anthropic's small-business plugin, does not need a payroll connector to work. Taking a spreadsheet in and producing a validated run sheet (the person-by-person hours and pay for the owner to approve) is a designed path, so Claude does not treat a missing connector as a blocker. The skill also covers a connected payroll source that reports employees but returns none. Claude does not stage a run from it, says the source is not delivering, and switches to the spreadsheet path.